`BetaManagedAgents*` is the name pattern for Managed Agents types in five Anthropic SDKs: Java, Go, C#, PHP and Rust. The asterisk stands for the rest of a type's name. Go event types follow the pattern, and so do PHP params. Managed Agents support in these SDKs is in beta. The C# SDK, one of the five, is distributed as a NuGet package.